**Q: Having seen plenty of plausible-looking wrong proofs, I want to know: what stops a math-proof siege run from accepting a worker's claimed proof too early?**

A double check of the text itself. In the siege skill of the math-proof Claude Code plugin, when a worker's answer holds a complete written proof or disproof of the goal (the claim the judge has set as the run's target), two more workers check that exact text line by line. Once both of them pass it, the judge either concludes or raises the goal to a more significant statement.

The MIN_ROUNDS setting governs early endings. Before round MIN_ROUNDS, a complete proof or disproof that has passed both line-by-line checks is the only way for the run to conclude.